Three kinds of work suit programmatic tool calling, the Claude API feature where Claude calls your tools from code in a code execution container. Large data processing benefits because tool results can be filtered or aggregated before reaching Claude's context. Multistep workflows save tokens and latency by calling tools serially or in a loop without sampling Claude between calls. Conditional logic lets the code make decisions from intermediate tool results. It requires `code_execution_20260120` or later.